**I've shipped a few Zoom integrations, and I'm fairly sure the Zoom plugin for Claude has a quick sanity checklist somewhere for when things break. Am I remembering that right?**

Yes. The zoom-general skill in the partner-built Zoom plugin (GitHub repository anthropics/knowledge-work-plugins) includes a file named RUNBOOK.md, which the skill lists under Operations and describes as a "5-minute preflight and debugging checklist." It therefore serves two moments: checking a Zoom integration before you run it, and working through a problem after something fails. The skill itself is the plugin's cross-product Zoom reference. For a guided route instead of a checklist, the plugin also offers a separate slash workflow, `/debug-zoom`, for triaging a broken Zoom integration.